**`reading_basis` on features in the claude-for-manufacturing geometry estimate**

`reading_basis` is a required enum on every feature row of the claude-for-manufacturing plugin's geometry estimate contract. Its values are `printed_callout`, `general_note`, `from_text` and `unreadable_flagged`, the same vocabulary that the plugin's intake form uses. The contract rules that a general-note tolerance applied to a feature is reading, and that it cites the note. Anything else, in the contract's words, "is not a tolerance at all."